**Q: I'm adapting my vault cleanup script for Claude Platform on AWS. Do I keep passing my Anthropic API key as a bearer token?**

The documented curl example for the beta Delete a Vault endpoint on Claude Platform on AWS uses no Anthropic API key. It signs the request with AWS SigV4, using your AWS credentials, through these options:

```bash
--aws-sigv4 "aws:amz:$AWS_REGION:aws-external-anthropic" \
--user "$AWS_ACCESS_KEY_ID:$AWS_SECRET_ACCESS_KEY" \
-H "x-amz-security-token: $AWS_SESSION_TOKEN"
```

The access key ID and secret go in `--user`, and the session token goes in `x-amz-security-token`. Attach them to a `DELETE` request for `https://aws-external-anthropic.$AWS_REGION.api.aws/v1/vaults/$VAULT_ID`, together with `anthropic-version: 2026-10-21`, `anthropic-beta: managed-agents-2026-04-01` and `anthropic-workspace-id: $ANTHROPIC_AWS_WORKSPACE_ID`.